**Isn't lower effort always a bad idea in Claude Code? I assumed I should never go below the default.**

Not always. Effort is the setting for how long Claude thinks, and `/effort low` is the right choice when you're iterating quickly and looking over each result anyway. Brainstorming fits, and so do a first sketch of something and a rename that touches a few files.

In those situations Claude hands you a starting point sooner. Because you are steering every step yourself, additional deliberation would have changed little apart from how long you waited. The condition that matters is your review: low effort makes sense when you check each result as it arrives.